**`focus: true` when a Claude Code mod opens a pane**

`focus: true` is the option with which a Claude Code mod requests keyboard focus for a pane as it opens it. A pane is a sidebar beside the transcript in a wide fullscreen terminal, or a framed region above the prompt otherwise. In JavaScript, the option goes in the `$.ui.open` call:

```javascript
on('command.run', { command: 'gallery' }, async ($) => {
  await $.ui.open({ id: 'gallery', focus: true, closeOnEscape: true })
  return {}
})
```

Typed letters reach an `Input` element, the mod's text field, only once that `Input` has the focus.